**Public `url` and `git-subdir` sources**

The `url` and `git-subdir` plugin sources in a Claude Code marketplace can point at a public git repository. When the entry gives an `https://` URL, Claude Code clones it over HTTPS with no credentials, so users without a git-host account can install the plugin. The form of the address matters: for a `git-subdir` source written as `owner/repo`, users who have no GitHub SSH key should set `CLAUDE_CODE_PLUGIN_PREFER_HTTPS=1`.